The Message Batches API is the Claude API endpoint `POST /v1/messages/batches`. It accepts Messages API requests and processes them asynchronously, so answers are collected later instead of arriving in the response to the submitting call. Work sent through it is billed at 50% of standard prices, and that reduction covers all token usage in the batch.